`agent.tool_use` is an event type in Claude Managed Agents (beta) for an agent's tool call. When the session uses a self-hosted sandbox, meaning one on your own infrastructure, such an event can be waiting for that sandbox to return the tool's result. Keep this in mind when you investigate a waiting session: what is outstanding may be a result from your sandbox.